**`--channels plugin:imessage@claude-plugins-official` and `/mcp reconnect`**

The `--channels` flag turns on the installed iMessage channel (research preview, macOS only) for a Claude Code session. Exit Claude Code and relaunch it like this:

```bash
claude --channels plugin:imessage@claude-plugins-official
```

Next, at the Claude Code prompt, reconnect the plugin's MCP server so it starts with Full Disk Access, the macOS permission for reading the Messages database:

```
/mcp reconnect plugin:imessage:imessage
```

Claude Code prints `Reconnected to plugin:imessage:imessage` once the server starts.